An internal tools analyst at a retail chain is compiling an inventory of the Slack workspaces where Claude is set up. For each one he wants the setup date, Slack's own ID, and where each setting's value comes from.

The Anthropic Terraform provider exposes these on the `anthropic_beta_claude_tag_slack_workspace` resource, which has four read-only attributes: `created_at`, `slack`, `sources` and `updated_at`.

`created_at` is the time the workspace was set up, by whichever route, and it does not change for as long as `id` does not. `slack` holds Slack's own identifier for the workspace, alongside the `slws_` identifier in `id`. `sources` gives, for each setting, the settings level that its value in `settings` comes from. `updated_at` is the time Claude Tag's record of the workspace last changed. He reads all four rather than setting them in configuration.